**`client.beta.sessions.create()` targeting a self-hosted environment (Python)**

`client.beta.sessions.create()` in the Python SDK opens a Claude Managed Agents (beta) session. Pass your agent's ID as `agent` and the self-hosted environment's ID as `environment_id`:

```python
client = anthropic.Anthropic()

session = client.beta.sessions.create(
    agent=agent_id,
    environment_id=environment_id,
)
```

The new session sits in the environment's queue until a worker, the process on your infrastructure that runs tool calls, claims it. Having no worker connected is not an error condition: the session remains queued rather than failing.